**D7 in the root-cause-capa 8D**

D7 is the system-level change in the 8D corrective action report drafted by root-cause-capa, a skill in Anthropic's Claude for Manufacturing plugin. It is one of the sections populated from the evidence. Its content depends partly on the recurrence check, one of the skill's four pattern checks. Where that check found an earlier CAPA (corrective and preventive action) that failed, D7 addresses why the earlier fix did not hold.